**Which `action` follows which kind of save?**

*Say Priya accepts a risk on a control with no attestation, saves it again as is, then switches it to Completed. What does the feed show?*

When the Compliance API's Activity Feed records all three saves, the `org_security_control_attestation_updated` activities carry these `action` values:

1. `attested`, because the control had no attestation.
2. `renewed`, because it was saved again with the same value.
3. `changed`, because it was saved again with another value.

Older data has one exception. A `changed` activity whose `created_at` falls on or before October 23, 2026 (UTC) can also record a save with the same value. You can spot such an activity because its `status` equals its `previous_status`.